A chat command at a film studio lets team leads type a team name, such as "colorists", to give that team a plugin. The developer passes the typed word straight into the URL and receives `400`; for an editor's personal plugin, the response is `404`.

Both responses follow from the installation settings endpoints of the Plugins API (Claude Enterprise only; Enterprise Admin API key), which control who can use a plugin. Their `{target}` path segment accepts two forms: the literal `organization`, for the organization-wide setting, or a group's `rbac_group_` ID. Anything else returns `400`. The command must translate the team into an ID from `GET /v1/organizations/rbac_groups`, which needs the `read:rbac_groups` scope.

```
POST /v1/organizations/plugins/{plugin_id}/installation_settings/rbac_group_01F3xQqQzXyWvUtSrQpOnMlK
```

The `404` arises because these endpoints apply only to organization-owned plugins. A member-owned plugin has shares instead, which this API exposes as read-only.